Tier placement is the step that decides which set of Claude API limits first applies to an organization, and it happens automatically. A usage tier is a level that bundles spend limits (maximum monthly cost) with rate limits (maximum requests and tokens per minute). The organization is put on one without choosing it. The initial placement is a starting point, since a move to a higher tier is possible over time.